If you run a Claude Enterprise (claude.ai) organization and look for a way to handle workspaces, API keys or rate limits through the Admin API, you will not find one, because those endpoints are reserved for Claude Console (Claude Platform) organizations. One beta feature does cross the line between the two organization types: the IP allowlist, which Enterprise and Console can both reach.